**Q: I already ran `%pip install` for the Agent SDK in the Cookbook notebook, so cron should find the package when it runs `scheduled_review.py`, right?**

Don't count on it. A notebook's `%pip install` reaches only that notebook's environment, and cron runs whichever interpreter the command names. The Claude Cookbook's scheduled repository reviewer therefore gets a service directory with its own virtual environment holding the Python Claude Agent SDK:

```bash
sudo mkdir -p /srv/reviewer && sudo chown $USER /srv/reviewer && cd /srv/reviewer
python3 -m venv .venv
.venv/bin/pip install "claude-agent-sdk>=0.2.140"
cp /path/to/scheduled_review.py .
```

The cron command then calls `.venv/bin/python`. Check the interpreter before you build the environment: `python3` must be 3.11 or later, because an older version fails at the script's first import.